**Keeping someone in the loop on a Claude Security Project**

A team lead may only want to follow what is happening with the vulnerabilities in a service, while other people handle the triage and the fixes. Claude Security, the codebase scanning feature that Claude Enterprise accounts can use in beta, organizes repositories into Projects and lets you share each one with specific members under a role. Of the three choices (Full, Triage, and View), the one meant for simply staying informed is View.